Efficient mode is a setting for the new unified Claude experience on Enterprise plans, which admin settings call Chat and Cowork unified. While it's on, organization members can use only Sonnet and Haiku models in that experience, and new sessions start on Claude Sonnet 5.5 at low effort. Other products aren't affected. As lower-cost models become available, Anthropic may update the default model and effort level to keep the best balance of performance and cost.